**`Its hooks.json hooks do not run` and `Its hooks module does not load`**

These two phrases open notes on the **Errors** tab of `/plugin` in Claude Code v2.1.296 or later. Each marks a plugin whose hooks were left out because another enabled plugin with the same manifest name, from a different marketplace, holds the name. `Its hooks.json hooks do not run` refers to hooks defined in `hooks/hooks.json`. `Its hooks module does not load` refers to a hooks module.